**Q: We haven't hooked up any payroll tool. Am I right that month-end-prep skips its payroll step for us?**

Correct. Step 5a, the payroll cross-check in the month-end-prep skill of Anthropic's Small Business plugin, runs only when a payroll connector is connected. The two it names are Gusto and QuickBooks Payroll. It treats them as peers and uses whichever one is connected.

If neither is connected, the skill tells Claude to skip the step and to say that the close packet carries no payroll column. The close packet is the skill's export at the end of the month's close, made up of an xlsx workbook and a one-page PDF.